# Preserved thinking and the append-only conversation

A Claude API request carries a system prompt (`system`), tool definitions (`tools`) and a list of `messages`. On models with preserved thinking, the thinking Claude produced in earlier turns depends on what came before it. These models are Claude Fable 5.2 and 5.1, Claude Mythos 5.2 and 5.1, Claude Opus 5.6 and 5.5, Claude Sonnet 5.6 and 5.5, and Claude Haiku 5.5. A change to the system prompt, the tools or an earlier message can make the later thinking invalid. The request then fails a test called the prefix check and can receive a 400 error.

An application avoids this by treating the conversation as append-only. Content already sent stays as it was. An update to tools, instructions or context goes at the end and remains there on later requests.

**Tools sit ahead of everything.** Because `tools` precedes all of the thinking in a conversation, adding, altering or dropping an entry invalidates the existing thinking. Rewording a single sentence of a tool description has that effect. Deferred tools are the exception.

**Assistant turns go back whole.** Each response's complete `content` array is returned in its original order. That includes thinking blocks with empty text. Such a block is not missing anything, since its `signature` carries the reasoning in encrypted form. Serializers, filters and stream parsers can break this exact round trip. A turn containing a `fallback` block is governed by a separate rule.

**Added context is part of the message.** When application code attaches context to a message, such as the name of the current branch, it must save that context together with the message. If it doesn't, the next request puts different content in front of the same thinking.